**Summarizing, clearing and restarting: managing context growth on Claude Platform**

Each turn of a Claude API conversation adds to the context window, the model's working memory, which holds the history along with the new output. Long conversations and agentic workflows eventually press against its limit, and the platform's responses work at different scales.

Server-side compaction operates on the conversation as a whole. It condenses earlier parts into a summary automatically, on the server, and the conversation can then continue past the context window limit. It is the recommended choice when conversations regularly come near that limit. Availability is in beta, for Claude 4.6 and later models and Claude Mythos Preview.

Context editing is meant for more specialized needs and targets particular kinds of content. Its tool result clearing strategy removes old tool results in agentic workflows. Its thinking block clearing strategy manages the thinking blocks left by earlier turns. A research agent whose history consists mostly of old tool output illustrates the first case.

Some agents span several sessions. For them, the design question concerns state artifacts, the records of the agent's state that a later session picks up. These should be built so that recovering context is quick when a new session begins. The memory tool's multisession pattern lays out one concrete way to do this.

Prompt caching is easily mistaken for another method of this kind, but it frees no space. Tokens in a cached prompt prefix continue to occupy the context window. Caching alters what you pay for them, while their count against the window stays the same.